A travel agency's engineer copies a working deployment to give Claude access to a second booking tool. The copy's client component rejects its credential as invalid.

In MCP tunnels for Claude Enterprise, the tunnel client's `invalid credential` message has five causes:

- **The connect token belongs to another tunnel:** Replace it. The old token is on the other tunnel's page, and she revokes it only if no install there uses it.
- **The tunnel ID differs from the tunnel's page:** Correct the wrong tunnel domain or ID.
- **The tunnel is archived:** Archiving is permanent, so create a new tunnel with the Helm or Docker Compose setup.
- **It's a research preview tunnel for chart 2 or earlier, marked "This is a beta tunnel":** Follow the Upgrading from research preview procedure.
- **The plan or compliance configuration rules out tunnels:** Contact the Anthropic account team.